A warehouse supervisor sees a healthy amount left in his monthly budget in Claude and is about to buy a new television, but his bank's app tells a tighter story.

Differences like this can happen in Personal Finance, Claude's beta feature for linked accounts on Pro, Max, and Ultra plans in the US. Three causes are worth checking:

- Balances can be a day or two old.
- An account linked through two logins may be counted twice.
- While Claude can't read a bank, the page's spending figures leave that bank out, so a budget can show more money left than he has.

Claude is also AI and can make mistakes. Before the purchase, he should check the important figures against his bank's own app or statements.